**Build log: first afternoon with the Python browser toolset**

13:10. Pasted Anthropic's starter example for the beta browser toolset in the Python SDK. It imports `ExampleBrowser` from `example_browser_provider`. That provider is made up, so there is nothing real behind either name. A driver is the object that operates the browser for Claude, and I need an actual provider's package and driver class here, configured as that provider's own docs describe.

13:40. Script shape, with the placeholder names still marked for replacement:

```python
from anthropic import Anthropic
from example_browser_provider import ExampleBrowser  # made-up provider

client = Anthropic()
with ExampleBrowser() as browser:
    runner = client.beta.messages.tool_runner(
        model="claude-sonnet-5-6",
        max_tokens=1024,
        tools=[browser],
        messages=[
            {"role": "user", "content": "Open example.com and list its links."}
        ],
    )
    for message in runner:
        print(message)
```

13:55. I went looking for a tool definition to put in `tools`. The entry is simply the driver instance: `tools=[browser]`.

14:05. I had also planned to write the agentic loop by hand. The tool runner can do it. Create it with `model`, `max_tokens`, `tools` and `messages`, then iterate with `for message in runner:`.

14:20. Checked that my model choice is valid. Fourteen models support the SDK browser and computer toolsets:

| Family | Model IDs |
|---|---|
| Sonnet | `claude-sonnet-5-6`, `claude-sonnet-5-5`, `claude-sonnet-5` |
| Opus | `claude-opus-5-6`, `claude-opus-5-5`, `claude-opus-5`, `claude-opus-4-8` |
| Haiku | `claude-haiku-5-5` |
| Fable | `claude-fable-5-2`, `claude-fable-5-1`, `claude-fable-5` |
| Mythos | `claude-mythos-5-2`, `claude-mythos-5-1`, `claude-mythos-5` |

`claude-sonnet-5-6` is in the table, so it stays.

14:30. Remaining task: swap the import line and the class name for the provider I pick.